# Design note: handling outcomes in a Ruby service that uses MCP tools

**Context.** The service calls Claude with Model Context Protocol (MCP) servers, which supply tools, and is moving to Anthropic Ruby SDK 2.24.0. That release (2026-12-21) added `claude-opus-5-6` and `claude-sonnet-5-6`, beta thinking titles and support for Academy enrollments. The note covers three things that the handler must distinguish.

**1. Error codes.** December's releases added codes that an older handler will not list:

| Code | Added in |
|---|---|
| `mcp_server_name_invalid` | 2.21.0 (2026-12-14) |
| `organization_mcp_servers_disabled` | 2.23.0 (2026-12-18) |
| `organization_media_urls_disabled` | 2.23.0 |
| `schema_compilation_rate_limit_exceeded` | 2.23.0 |
| `cmek_not_approved` (message creation) | 2.24.0 |

Decision: each code gets its own branch, and unknown codes go to a default branch that logs them.

**2. Stop reasons.** `schema_enforcement_failed` arrived in 2.24.0 as a stop reason. Despite the shared word, it is a different kind of value from the error code `schema_compilation_rate_limit_exceeded`. Decision: handle it where stop reasons are handled.

**3. Tool result content.** Version 2.23.0 added images in MCP tool results. The service sends `mcp-client-2026-11-21` in place of its earlier MCP beta header. Because each item of `mcp_tool_result` content is either a text block or an image block in the beta types, the current loop, which assumes text, is unsafe. Decision: inspect every item's type before using it.